# Code review: three Claude Code `PreToolUse` handlers for Windows without Git Bash

These command hooks run before tool calls. The suggested `"onFailure": "block"`, which blocks the call when a hook fails, needs Claude Code v2.1.295 or later.

**Handler 1: a single executable**

```json
{ "type": "command", "command": "C:\\Tools\\guard.exe", "args": [] }
```

Using `command` plus `args` gives exec form, so Claude Code starts the program without a shell. That suits one `.exe`, but not a `.cmd` or `.bat` file. Please add `"onFailure": "block"`. As written, the call can go ahead if `guard.exe` fails, is missing, or times out.

**Handler 2: a PowerShell guard**

```json
{ "type": "command", "command": "& \"$env:CLAUDE_PROJECT_DIR\\.claude\\hooks\\guard.ps1\"" }
```

With `onFailure` unset, this stops blocking on failure as soon as Git for Windows is installed and Claude Code finds Git Bash. Add `"onFailure": "block"` so failures and timeouts block either way, and `"shell": "powershell"` so it stays in PowerShell instead of moving to Git Bash.

**Handler 3: a linter that exits 1 to warn**

```json
{
  "type": "command",
  "shell": "powershell",
  "command": "& \"$env:CLAUDE_PROJECT_DIR\\.claude\\hooks\\lint.ps1\"",
  "onFailure": "continue"
}
```

The goal is to warn but still block on a crash. `"continue"` can't do that, since the call proceeds on exit code 1 whether it means a warning or a crash. Change it to `"block"` and exit 0 on the warning path, printing one JSON object to stdout:

```json
{ "systemMessage": "Lint warning: review this command" }
```

Printing `permissionDecision: "allow"` while keeping exit code 1 won't work. For a command hook, any code other than 0 or 2 counts as a failure even with allowing JSON.